**Q: I look after the electricity, gas and broadband bills at home, and I can never recall what I paid or when. Does the MyBills AI plugin for Claude remember any of this?**

It keeps two kinds of records. Bills that you check with MyBills AI are saved for next time. Separately, every bill you have paid stays in your history with its amount, date and time, so an earlier electricity, piped gas or broadband payment can be found there. Payments themselves are made on recip.to rather than inside Claude. You sign in to MyBills AI with your own mobile number, and you see only your own bills.